**Automating billing and finance work through MCP**

Automated billing and finance workflows are the stated purpose of one plugin in the Claude marketplace on claude.com. That plugin links MCP (Model Context Protocol) to Zoho Books, and it appears in the marketplace as the Zoho Books plugin. Among the tools shown for it are `list_invoices`, `get_expense` and `create_purchase_order`. Anthropic notes on the same page that it does not control which tools developers make available.